A graduate student picks up a former labmate's notebook that summarizes astronomy papers. The notebook requests `claude-3-opus-20240229` from the Claude API, and the first call fails. She checks her key and her network and finds nothing wrong with either.

The model name is the problem. Claude Opus 3 was deprecated on June 30, 2025 and retired on January 5, 2026. A retired model is no longer available for use, and the Messages API on the Claude API returns a 404 `not_found_error` when asked for one.

For Claude Opus 3, the recommended replacement is `claude-opus-4-8`. She edits the notebook to use that ID. Because the summaries will now come from a different model than her labmate used, she tests it on a few papers she knows well.